The research-connector pre-flight in the `dsar-response` skill of Anthropic's privacy-legal plugin runs before Claude emits either letter for a Data Subject Access Request (DSAR) or the internal exemption analysis. Claude checks whether a legal research connector is reachable: Westlaw, an EUR-Lex or regulator-site connector, or a firm-configured research MCP. If none is configured or none returns results, that is recorded in the **Sources:** line of the internal reviewer note, not on the letters and not in a standalone banner. The note warns that claimed exemptions, response deadlines and extension mechanisms are especially fabrication-prone. Per-citation `[model knowledge — verify]` tags remain inline.